**When `~/.claude` instructions stop loading**

If Claude Code no longer picks up your `~/.claude` instructions after an update to 2.1.347, look at whether a separate config directory is set. To bring the instructions back, link that directory's `rules` to `~/.claude/rules` and put the following line in its `CLAUDE.md`:

```
@~/.claude/CLAUDE.md
```

The behavior comes from a change that Anthropic marks as breaking, and it applies whenever `CLAUDE_CONFIG_DIR` is set.